**Is the parsing step the same in every Claude SDK?**

*I'm writing an internal guide for teams on PHP, Ruby and Rust. Can one paragraph cover how to read a reply when the request carried a raw JSON schema?*

You'll need a variant per language. Structured outputs give you a reply that follows the schema in all three, but the reading code differs. PHP locates the text block in `$message->content` and decodes its text:

```php
$contact = json_decode($textBlock->text, associative: true);
```

Ruby also locates the text block first, then uses `JSON.parse`:

```ruby
text = response.content.find { it.type == :text }.text
contact = JSON.parse(text)
```

Rust skips the search and calls a method directly on the response:

```rust
let contact: Value = response.parse_output()?;
```

PHP ends with an associative array, Ruby with a string-keyed hash, and Rust with a `serde_json::Value`.